Since task budgets are in beta on the Claude API, C# code that has been calling `client.Messages.*` moves to `client.Beta.Messages.*` to use one, along with the `MessageCreateParams` from `Anthropic.Models.Beta.Messages`. The budget is written as two nested objects. The outer object is a `BetaOutputConfig`, and the inner object, assigned to its `TaskBudget` property, is a `BetaTokenTaskBudget` (fields elided as `...`).

```csharp
var outputConfig = new BetaOutputConfig { TaskBudget = new BetaTokenTaskBudget { ... } };
```